To let people across six Claude plans (Free, Pro, Max, Ultra, Team, and Enterprise) find and add a plugin you built, submit it to Anthropic's directory. A plugin is a package of skills, MCP connectors, commands and agents added to Claude as one unit. Submitting isn't enough to make it available: people can find it only after it's published, and Anthropic checks it before listing it.